**We cache the checkpoint response for a few hours to save calls, and now fresh Access Transparency events look like they aren't in the log. Is that related?**

Very likely. Never cache a checkpoint from the transparency log, the beta Compliance API feature for verifying Access Transparency events. A checkpoint states the log's tree size, and a new one is published whenever the log grows. An old copy conceals the current size, so events served since then appear uncovered.

Fetch `GET /v1/compliance/transparency_log/checkpoint` fresh each time you need the latest state. The response is served with `Cache-Control: private, no-store`.

Saving the last checkpoint you verified is a different practice, and you should do it. That durable copy lets you demand proof later that the log still contains everything it covered. It does not stand in for the latest checkpoint.